An application that runs in two regions on Claude Platform on AWS will see only part of its usage and spend in a single report request, since that request reaches just one region's workspaces. The full figure comes from listing the regions the code uses, querying each, and summing the results. This per-region behavior applies to reads from the Usage and Cost Analytics API on that platform.